When a shipment is flagged late, a freight-forwarding app opens an assistant run and then sends the question separately. Sometimes the worker crashes in between, leaving a run with no question and no label.

One CreateSession call in Claude Managed Agents (beta, header `anthropic-beta: managed-agents-2026-04-01`) can carry the opening message. The `initial_events` array sends events at creation and starts the agent loop in the same call:

```json
{
  "agent": "agent_abc123",
  "environment_id": "env_abc123",
  "title": "Late shipment check",
  "metadata": { "route": "rotterdam" },
  "async_tools": { "type": "enabled" },
  "initial_events": [
    { "type": "user.message", "content": [{ "type": "text", "text": "Summarize the delay." }] }
  ]
}
```

The body also takes an optional `title` string, `metadata` key-value pairs and `async_tools`, all shown above. Up to 50 initial events are allowed, only `user.message` and `user.define_outcome` are accepted, and validation is all-or-nothing.